A cut of more than 90% in submission review time, along with review of 100% of applicable submissions, is what Anthropic's case study "Reinventing commercial underwriting" reports for the insurer AIG. In 2023 the company had lacked the resources to review every applicable submission. The case study attributes both results to Underwriting by AIG Assist and limits them to where that tool was deployed.